**I teach, and I always have a few kids stuck while I'm helping someone else. What does RileyBot change about that?**

Adam Webster, the architect of the Claude-powered K-12 assistant RileyBot, described this situation in Anthropic's case study. In a normal classroom, he said, if a teacher is helping one student, three others might be stuck waiting. With the tool available, the teacher can tell those three to get started with RileyBot and promise to come back. In his account, the teacher returns and hears "we're okay; we sorted it ourselves." Webster added that even though RileyBot helped them, the students "feel amazing because they were in control of solving the problem."